**Output options for a weekly plan from Claude**

Claude is not limited to a Word document when it delivers a weekly plan. It can save the plan as a spreadsheet, add it to the user's Notion workspace, or send it to the user as a Slack message. Putting the plan into everyday tools such as Notion or Slack takes two steps: enable the connectors (the integrations that link Claude to those tools), then ask Claude to output the plan there.